`get-trusted-access-program` lets an applicant follow Anthropic's review of its request to become an Enterprise Frontier Safeguards (EFS) platform on Amazon Bedrock, a company that offers EFS to the end customers it serves Claude to. Run it with the platform program's identifier in `us-east-1`:

```bash
aws bedrock get-trusted-access-program \
  --program-identifier anthropic-efs-platform \
  --region us-east-1
```

When the returned status is `eligible`, the application has been approved.